**Statement handle lifetime in the Snowflake SQL API v2**

A statement handle is the identifier used to poll a submitted statement and fetch its results:

```
GET /api/v2/statements/{handle}
```

Snowflake retains those results for 24 hours. Once that period ends, the `GET` returns `404`, and re-running the SQL is the only way to reproduce the result. This is noted in the reference of the snowflake-api skill in Anthropic's claude-tag-plugins repository.